**Think about SSO before widening account activity records**

Verifying an email domain can affect SSO, which mattered to organizations that wanted sign-outs, account deletions, and similar account activities recorded for more members. Verification was the stated way to get those records for members whose domains the parent organization had not yet verified. Entries from before the change remained available either way. The requirement dated from November 13, 2026, and applied to the Activity Feed of the Compliance API.